An aquarium's visitor guide answers questions about the animals using Claude Models on Google Cloud (Google managed). Each request already shows up in the team's traces. A ticket on the backlog proposes a multi-step agent for planning school visits and assumes that the same visibility comes along.

The developer should check that assumption. The existing spans, one for each request, come from OpenTelemetry tracing in the Anthropic SDK. Four platforms list it for the Messages API, on all models, without listing Managed Agents:

- Amazon Bedrock
- Amazon Bedrock (bedrock-runtime)
- Claude Models on Google Cloud (Google managed)
- Microsoft Foundry

The visitor guide's Messages API calls are covered where they are. SDK tracing of Managed Agents is listed for the Claude API, Claude Platform on AWS, and Claude Models on Google Cloud (Anthropic managed), so the planning agent's traced traffic points to one of those.